**The stored-versions fix and its risk**

The stored-versions fix records `v1beta1` as the only stored version of each Agent Sandbox resource type. It is used on a GKE cluster that reached 1.37.2-gke.1325000 before self-hosted Claude Managed Agents finished its move from `v1alpha1`. Running it could make every object of a type unreadable. Ask Google Cloud support before you start. The one exception is when step 4 of the move, the loop that stores every object as `v1beta1`, patched every object on 1.36.3-gke.1767000 or a later 1.36 version.